**I assumed Claude gets my structured outputs schema exactly as I wrote it. If one of my integer fields says `minimum: 100`, Claude sees that keyword, right?**

Not when a Claude SDK helper transforms the schema, which most helpers do for unsupported features. `minimum` is one of the constraints that structured outputs doesn't support, so the helper sends Claude a simplified schema. Your field goes out as a plain integer with no `minimum` keyword on it.

The limit isn't thrown away, though. The SDK adds the text `{minimum: 100}` to the description of that field, so Claude receives the requirement as part of the description.

This rewrite doesn't happen in the Java SDK, which leaves schemas untransformed and rejects unsupported constraints during local schema validation.